Kodif uses Claude in Amazon Bedrock to power autonomous customer service agents that handle complex workflows like refunds and cancellations. According to Anthropic's case study, support teams build these automations with natural language instructions, and the automations interact with multiple tools like Shopify while maintaining a consistent brand voice. Each one includes detailed reasoning for its decisions, which makes the AI's actions transparent and debuggable.